**`*` turns `subject_prefix` into a prefix match**

An asterisk at the end of `subject_prefix` makes a Claude API Workload Identity Federation rule do a prefix match. For EKS, where the token's `sub` claim has the form `system:serviceaccount:<namespace>:<service-account-name>`, the wildcard can open a rule to a full namespace:

```json
"subject_prefix": "system:serviceaccount:inference:*"
```

Use this value only if every Kubernetes service account in `inference` should map to the same Anthropic service account. Otherwise be as specific as the workload allows.